# Code review: a first Claude call with the Anthropic Go SDK

The change under review adds `main.go` to a new module created with `go mod init claude-quickstart` and `go get github.com/anthropics/anthropic-sdk-go/v2`.

```go
package main

import (
	"context"
	"fmt"
	"log"

	"github.com/anthropics/anthropic-sdk-go/v2"
)

func main() {
	client := anthropic.NewClient()

	message, err := client.Messages.New(context.Background(), anthropic.MessageNewParams{
		Model:     anthropic.ModelClaudeOpus5_6,
		MaxTokens: 1000,
		Messages: []anthropic.MessageParam{
			anthropic.NewUserMessage(anthropic.NewTextBlock("Why do leaves change color?")),
		},
	})
	if err != nil {
		log.Fatal(err)
	}

	for _, block := range message.Content {
		if textBlock, ok := block.AsAny().(anthropic.TextBlock); ok {
			fmt.Println(textBlock.Text)
		}
	}
}
```

**Import path.** The import ends in `/v2`, matching the `go get` command, and the code refers to the package as `anthropic`. Both are correct.

**Request.** `client.Messages.New` gets a context first and an `anthropic.MessageNewParams` value second. The model `claude-opus-5-6` is chosen through `anthropic.ModelClaudeOpus5_6`. The user message is assembled by wrapping `anthropic.NewTextBlock` in `anthropic.NewUserMessage`, inside a slice of `anthropic.MessageParam`.

**Error handling.** The call returns a message and an error, and `err` is tested before the message is used.

**Output.** Content blocks are the pieces that make up a Messages API response. The loop calls `AsAny()` on each and asserts the type `anthropic.TextBlock`, so printing happens only when `ok` is true.

**Overall structure.** Creating a client, sending one request with a model, max tokens and one user message, and printing text blocks is the sequence that the Python, TypeScript and C# quickstarts also follow. Approved; `go run .` runs it.